Explaining why an adjustment serves the client's interest is left to the advisor: if the advisor has not stated the reasoning in the conversation, the cell is to read "— advisor to complete". The rest of each row gives the account, action, security and amount, plus what the adjustment addresses, carried over from the draft plan. This layout is the Adjustments & Rationale table of the Rebalance Rationale Memo, a template in Anthropic's Claude for Financial Advisors plugin.